Tomás is writing a desktop app that connects to Model Context Protocol (MCP) servers. A user has chosen a prompt called `code_review` and typed "py" in the language box, and Tomás needs to ask the server what might come next.

MCP's completion feature handles this with the `completion/complete` method. Its params contain `ref`, which says what is being completed, and `argument`, an object holding the argument's `name` and its current `value`:

```json
{
  "jsonrpc": "2.0",
  "id": 1,
  "method": "completion/complete",
  "params": {
    "ref": {
      "type": "ref/prompt",
      "name": "code_review"
    },
    "argument": {
      "name": "language",
      "value": "py"
    }
  }
}
```

This example is shortened. It leaves out the `_meta` request metadata, and a real request MUST include the required `_meta` fields, so Tomás has to add them before sending.